GitHub Actions can carry a Claude Code verification skill, meaning a skill that has Claude check work and attempt to fix it, beyond the developer's own machine. The developer defines a job that invokes Claude with the skill. The same checks that run locally then fire on every push or pull request. Delba de Oliveira's July 22, 2026 article on verification loops listed this among the common approaches.